**Advisor tool nudge: the over-calling trade-off**

The mid-conversation nudge, a user message reminding an executor model to consult a stronger model through the Claude API's beta advisor tool, raises the advisor call rate. That can push trivially simple tasks into an unnecessary consult. For a workload mixing simple and complex tasks, consider raising `NUDGE_TURN` (the assistant turn before which the reminder is sent, default 2 in Anthropic's Python example) to 3, so two-turn tasks complete first. Alternatively, gate the nudge on a task-complexity signal you already compute.

```python
NUDGE_TURN = 3
```